Long chats in a home-renovation advisor are getting slower and pricier, since each turn resends the system prompt, the tool definitions and the whole conversation so far. The developer has been trimming old messages by hand and wonders whether running through AWS rules out a better fix.

Prompt caching addresses this, and it is available on Claude Platform on AWS. It caches tools, system prompts and message history to reduce latency and cost, which matches the three things this advisor keeps resending. All prompt caching capabilities are offered there: the 5-minute TTL (time to live, or how long a cache entry lasts), the 1-hour TTL and automatic caching. The developer can choose among the same options that the first-party Claude API provides, because Claude Platform on AWS uses Claude API endpoints directly.